**Starting the day knowing who needs to act**

A morning recap is more useful when it points to pending actions, and asking Claude for anything "waiting on someone" produces that. Combine the phrase with a weekday time and your timezone, since schedules run in UTC:

```text
@Claude every weekday at 9am Eastern, post a summary of open threads in this channel and anything that looks like it's waiting on someone.
```

Sent in a Slack channel Claude is in, this message creates Claude Tag's daily standup summary routine.